**Retrospective (illustrative): the pull-request bot that went quiet**

**What happened.** A team's pull-request bot had been tuned for an earlier Claude model. After the team pointed it at Claude Opus 4.8, recall on their test cases (the share of known bugs that the bot reported) went down. One engineer proposed switching back.

**Cause.** The review prompt still said "be conservative" and "don't nitpick." Claude Opus 4.8 might follow phrases like these more faithfully than earlier models, identifying a bug and then leaving it out because it judges the bug to be under the stated bar. A recall drop of this kind likely comes from the harness and not from weaker bug finding.

**A second finding.** The pipeline already had a later stage that removed duplicates and ranked comments, but the prompt never mentioned it.

**Changes made.**

1. The conservative phrases were deleted.
2. The prompt now asks for every issue, uncertain and low-severity ones included, with no filtering for importance or confidence.
3. It states the aim in these words:

```text
Your goal here is coverage: it is better to surface a finding that later gets filtered out than to silently drop a real bug.
```

4. It tells Claude Opus 4.8 explicitly that finding is for coverage and that a separate step does the filtering. Taking confidence filtering out of the finding step often helps. A team without such a stage could still use a prompt that refers to a separate verification step.

**Follow-up.** No prompt edit counts as a fix until it is measured. The team iterates on each version against a subset of its evals and test cases, looking for gains in recall or in F1 score, which combines recall with precision.